**Timeline: The Four Stages of Building Outtake's Recon Agent**

Outtake, an AI cybersecurity company, built its autonomous cyber investigator, the Recon Agent, in roughly four stages, according to Anthropic's July 2026 account. Each stage involved understanding what a good investigation looked like and progressively handing that judgment to the agent.

**Stage 1: Become the expert first.** Engineers ran real cyber investigations themselves before building anything, and they drew on the domain expertise of customers and design partners. They defined what evidence matters, how to organize it, and what separates an actionable conclusion from a guess. That standard stayed fixed as the reference point for later stages.

**Stage 2: Prototype in Claude Code.** The team had started with traditional agent frameworks, then realized the agent had to write and run code, build tools on the fly, and interact with malicious domains. Prototyping in Claude Code produced the core design principle: tight constraints at the orchestration level, with freedom to improvise wherever judgment was required.

**Stage 3: Graduate to a production-grade harness.** The Claude Agent SDK took the agent into production. Skills and patterns carried over from Claude Code, so velocity held, and the team gained tighter control over memory, context, and the file system without rebuilding the agent loop or session handling.

**Stage 4: Build a tight iteration loop driven by evals.** Evals, which test the agent against scenarios, were integrated from the very beginning. The resulting suite runs many scenarios at once, and it let the team make sweeping changes safely, including model upgrades and full memory-system refactors.